A professor is converting twelve chapters of handwritten analysis notes with Claude, one new chat per chapter. She keeps a text file of reminders, covering which color theorems get and how they are numbered, and pastes it in each time. When she forgets, she has to explain her style again.

A Project in Claude replaces that text file. It maintains context across conversations, so it suits anyone converting multiple chapters of course materials. Within it, Claude remembers her visual preferences, her theorem numbering scheme, her color choices and her formatting standards. She creates one Project for the course, sets out those preferences there, and holds each chapter's conversation in that Project, which keeps chapter nine consistent with chapter one.